The Anthropic API, one of Anthropic's commercial products, carries a default commitment about training: Anthropic does not use API data for training. One exception applies. Where a customer has an agreement with Anthropic that states otherwise, the commitment does not cover that customer's data. For every API customer without such an agreement, what they send through the API stays out of training.